"We can see that things happened, but can we see who is in which group, and what was said?" A product manager at a travel agency on Claude Enterprise puts this question to the developer scoping an internal oversight portal.

For Claude Enterprise organizations, the Compliance API reaches well past the Activity Feed of events. It also covers:

- the directory of users, roles, and groups across every linked organization;
- the effective settings in force for each organization;
- the chats, files, and projects in claude.ai organizations;
- sessions in Cowork, Claude Code, Claude Science, Claude for Microsoft 365, the Claude add-ins for Google Docs, Google Sheets, and Google Slides, Claude in Chrome, Claude Tag, and the new projects experience.

The developer can therefore build the portal on endpoints under `/v1/compliance/*`. These directory, settings, and content endpoints require a Compliance Access Key carrying the relevant scope.